**Some pull requests touch four files, others a few hundred. Do I need two differently configured lead agents in Claude Managed Agents?**

One lead can cover both sizes. In a multiagent session (beta), it spawns reviewer threads for an ordinary change and switches to a dynamic workflow for a large one, since a workflow run handles work with many pieces better than a roster. The switch is a sentence in the lead's `system` prompt, for example: "When the change touches more files than three reviewers can cover, start a workflow run that gives each file to a Concurrency reviewer instead."

List the reviewer for workflows as well. In Python, inside a `multiagent` value of type `multiagent_20261001`, with `reviewer` as the created agent:

```python
"workflows": {"type": "enabled", "predefined_agents": [reviewer.id],
              "inline_agents": {"type": "disabled"}}
```